**What gives agents their power, according to Anthropic?**

In the guide "Building Effective AI Agents," Anthropic credits a combination of capacities. Agents can reason autonomously and select their own tools. Alongside that, they can recover from errors and maintain persistence toward completing a goal. The guide presents these as working together: the reasoning and tool selection are "combined with" the error recovery and persistence. An AI agent here means a system evolved from large language models that directs its own processes and tool usage to accomplish complex tasks.